**Q: I'm new to building agents. My compaction request got rejected right after Claude asked to use a tool. What did I do wrong?**

You most likely asked for the summary while a tool call was still unanswered. On-demand compaction is the Claude API beta (header `compact-2026-09-04`) that summarizes a conversation when you send `compaction: {"type": "summarize"}`. If the last `assistant` turn in that conversation ends in a tool call, the API rejects the request unless that turn's tool results have been sent first.

Change the order in your agent. Run the tool that Claude requested, send the results for that turn, and only afterward request the summary. An agent that notices its token count is high in the middle of a tool call should finish the tool exchange before compacting.